**The `claude_chat_id` field of Get artifact metadata**

`claude_chat_id` is a string in the JSON returned by the Claude API compliance endpoint `GET /v1/compliance/apps/artifacts/{artifact_version_id}`. It identifies the chat that the artifact belongs to. The field sits alongside the artifact's own identifiers, `id` and `version_id`, and unlike `title` and `artifact_type`, its type is a plain string with no null option.